**Q: If I typo `modelCatalogUrl` in Claude Desktop on 3P, it falls back to Anthropic's server, doesn't it? Also, can I tweak descriptions in our mirrored copy?**

No on both counts. In Claude Desktop on 3P (third-party), `modelCatalogUrl` (since version 2.110.0, not available in the Admin Console) points the app at an internal mirror of Anthropic's signed model catalog, which supplies model picker names, descriptions and effort options. An invalid value turns the catalog fetch off, and the app does not fall back to `downloads.claude.ai`.

Editing fails too: the app refuses an edited or re-signed copy and keeps its last good one. Use an `https://` URL that serves the file directly, because the app does not follow redirects.